Watching his credit balance shrink, a freelance video producer notices a pattern. He keeps paying for full clips, then discarding them because the opening shot showed the product wrong from the start.

The QuickDesign skill in the `quickdesign` plugin (anthropics/claude-plugins-community) handles this by composing the first frame with the image model Nano Banana 2 before that frame goes into Seedance R2V, the reference-to-video mode that generates a clip from reference images. The reasoning is cost. By the skill's figures, a Nano Banana 2 edit runs about 12 credits, while a Seedance render runs about 250–500 credits. The skill says a wrong first frame chained into R2V wastes 50× the cost. For the producer, the order of work is to settle the still image in Nano Banana 2 first and then pass it on to Seedance R2V.